A dashboard that shows consumption next to spend makes two requests to the Claude Admin API, because its beta analytics resource keeps usage and cost in separate lists. Cost comes from `/v1/organizations/analytics/cost` (CLI: `ant beta:organization:analytics:cost list`), and usage comes from `/v1/organizations/analytics/usage` (CLI: `ant beta:organization:analytics:usage list`). These differ from the legacy `usage_report/messages` and `cost_report` endpoints, which remain supported but are absent from the SDKs. In Python, the methods are `analytics.usage.list` and `analytics.cost.list` under `client.beta.organization`.

```python
usage = client.beta.organization.analytics.usage.list
cost = client.beta.organization.analytics.cost.list
```